Users of Hana's Claude Code plugin keep making mistakes when they write its configuration by hand, so she wants a guided setup. According to the plugin-settings skill in the plugin-dev plugin, a plugin command can create the settings file itself. The command asks for preferences, writes `.claude/my-plugin.local.md` with YAML frontmatter (the structured block between `---` markers), fills in values from the answers, confirms the save, and ends with a restart reminder. The skill's command text reads:

```markdown
# Setup Command

Steps:
1. Ask user for configuration preferences
2. Create `.claude/my-plugin.local.md` with YAML frontmatter
3. Set appropriate values based on user input
4. Inform user that settings are saved
5. Remind user to restart Claude Code for hooks to recognize changes
```

The fifth step matters because hooks recognize the changes only after Claude Code is restarted.